**What kind of data error does the Claude for Manufacturing plugin worry about most? I assumed it would be unit conversions.**

Units get their own warning, but the top spot goes to time. The shared guidance file `absent-is-not-zero.md` in Anthropic's Claude for Manufacturing plugin, kept in the GitHub repository anthropics/claude-plugins-official, calls cross-system timestamp alignment "the highest-risk correctness issue in this build." It frames time as a correctness problem rather than a formatting one. The reasoning ties back to the file's main theme, which is that missing data gets misread as a fact about the plant: a misaligned timestamp is a hole in the data that looks like a value. The field is filled in, so nothing signals that the answer built on it could be wrong.